Name the format, set the tone, paste one good example: these three moves make up a strong request when a user wants Claude to package a recurring task for reuse. They matter because most of the work is done by the user's own description of the task. What Claude builds from that description is a Claude Skill.